Photographers wait while an archive-tagging agent works through folders of captions. The developer has drafted a paragraph-long prompt demanding a full report whenever the agent falls silent, yet what users need is a short line, with the tagging still going on afterwards.

Anthropic's Python example for the Claude API, running `claude-opus-5-6`, uses a single sentence:

```python
REMINDER = (
    "The user hasn't heard from you in a while: "
    "say in a few words what you're doing, then continue."
)
```

It states the situation, asks for a brief status, and tells Claude to keep working. The text is the `content` of a turn-scoped system message, an entry with `"role": "system"` and `"clear_at": "next_user_message"` whose instruction ends at the next user message. That feature is in beta under `mid-conversation-system-clear-at-2026-08-21`. The example appends it after the tool results, following five silent steps, and no more than three times while Claude remains quiet.